`mcpToolTimeoutSec` is a Claude Desktop managed setting for the timeout of MCP tool calls. Release v19.56994.1 (2026-12-22) changed how time is counted when the setting is unset. For calls in the Claude tab to MCP servers that exchange files, the user's approval and the file transfers stopped counting toward the 180 seconds. The server still had 180 seconds to answer, and the whole call could take up to an hour.